**Q: We build on the Claude Platform and manage everything in Claude Console. Can we use the Connectors API with our Admin API key?**

Not from a Claude Console organization. The Connectors API, which includes endpoints such as List Connector Request Blocks (`GET /v1/organizations/connector_request_blocks`) for seeing which directory connectors members can't request in claude.ai, is in beta and available to Claude Enterprise organizations only. Claude Platform (Claude Console) organizations are excluded.

There is a second exclusion: the Connectors API is not available to organizations with HIPAA readiness enabled. To use it, an organization must be on Claude Enterprise and must not have HIPAA readiness enabled.